In a fitness-coaching app, workout plans come from a Claude Managed Agents session (beta) driven by a Rust service. The developer's code posts the athlete's request, then connects to listen, and the first sentences of the plan are now and then absent from the screen.

The order is the cause. A session's event stream carries only events that occur after it is opened, so anything the agent emits between the post and the connection never arrives on it. In the Rust SDK, open the stream first and send the opening message second:

```rust
use anthropic::types::beta::sessions::events::{BetaManagedAgentsEventParams, EventSendParams};

let events = client.beta().sessions().events();
let mut stream = events.stream(&session.id).await?;

let first = BetaManagedAgentsEventParams::user_message("Plan a four-week 5K program");
events
    .send(EventSendParams::builder().session_id(&session.id).events([first]).build())
    .await?;
```

The loop that reads `stream` starts after these two calls.